Connectors link Claude Cowork to the tools a team already uses, so Claude can work directly with those systems during regulatory analysis. The user adds one connector for each tool Claude should use. Google Drive, Microsoft 365 and CoCounsel Legal (Thomson Reuters) are examples for this kind of work. Permissions and access stay under the user's control.